The Anthropic access token issued through Workload Identity Federation has three defining properties: it is short-lived, it is bound to a service account (a named, non-human identity in your organization), and it is scoped to a single workspace. A workload obtains it by presenting a JWT signed by its own identity provider. Anthropic issues the token only after validating that JWT against the trust rules you have configured in the Claude Console.